**Q: In the MCP Extension Support Matrix, some Events cells say "Webhook" or "Poll, push" rather than showing a check. What's the difference?**

The Model Context Protocol (MCP) Events extension, `io.modelcontextprotocol/events`, lets a client subscribe to upstream events and has three delivery modes: poll, push and webhook. A check in that column means the client supports all three. A cell that names modes is narrower: the client supports those modes and no others. For example, Claude Code is listed with "Poll, push", so webhook delivery is excluded, while ChatGPT is listed with "Webhook", which excludes poll and push. Keep in mind that the matrix is community-maintained, and that most of these Events implementations predate SEP-3415 reaching Final and track the draft specification.